**Q: If I give my agent a key as an environment variable through a vault, can it just print the variable and read my secret?**

It can't see the real value. In Claude Managed Agents (beta, header `managed-agents-2026-04-01`), an `environment_variable` vault credential is keyed by `secret_name`, the variable's name, and the sandbox holds only an opaque placeholder. The real secret replaces the placeholder at egress, when the agent sends an outbound request.

This type fits CLIs, SDKs and direct API calls that authenticate through an environment variable. It works for clients that send the secret value verbatim in the outbound request, so check your client's eligibility before configuring one. Self-hosted sandboxes don't support this credential type yet.